A craft brewery's developer copies fermentation tank temperatures into a prompt each morning so that an assistant can advise the brewers. By noon the numbers are stale, and only the brewery's own monitoring application can read the tanks.

A custom tool in Claude Managed Agents (beta, header `managed-agents-2026-04-01`) replaces the copying. A custom tool is a user-defined operation that the application performs itself and whose result goes back to Claude. The developer specifies which operations are available, such as a tank reading, and what each one returns. Claude determines when to call the operation and how.

In the agent's `tools` list, the entry has `"type": "custom"`, a `name`, a `description` and an `input_schema` for its parameters. The idea is analogous to user-defined client tools in the Messages API, so experience with those carries over.